From running long studies, a site director knows that more than 15% of his participants tend to leave before the final visit. He wants the enrollment target to reflect his own figure.

The sample size calculation in the clinical-trial-protocol skill, part of Anthropic's anthropics/healthcare GitHub repository, has three optional parameters with defaults. Step 4 has Claude present them this way:

```
Optional parameters (press Enter to use defaults):
- Alpha (Type I error rate): 0.05 (5%)
- Power: 0.80 (80%)
- Expected dropout rate: 0.15 (15%)

Would you like to customize these optional parameters? (Yes/No, default: No)
```

The default answer is No, so accepting it keeps alpha at 0.05, power at 0.80 and dropout at 0.15. The director should answer Yes. Claude then asks for each parameter, and he can supply his dropout rate while giving 0.05 and 0.80 for the other two.